**I got `session.thread_status_terminated` from Claude Managed Agents. That means the subagent crashed, right?**

Not necessarily. In Claude Managed Agents (beta), this event says that a session thread, where one agent of a multiagent session works, has terminated and accepts no further input. An unrecoverable error is one possible cause, but archiving the thread is another. An advisor thread, which carries an advisor consultation, also terminates when that consultation ends.

So an alert that treats every such event as a failure would fire on routine archiving and on completed consultations. What holds in every case is that the thread is closed to input. That separates it from `session.thread_status_idle`, where the agent is awaiting input. A `user.interrupt` that names a terminated thread returns a 400 error.